**Approved, but no result has appeared**

A custom tool call that was approved and still has no output is waiting for your code. Claude Managed Agents (beta) does not execute custom tools; the application does. For a tool such as `add_ticket_note`, your application must add the note itself and send the custom tool result back after the approval. Permission is all that an allowing `user.tool_confirmation` event supplies for a custom tool.